Backend developer Ines asks Claude to read a library's online manual during a coding session in Claude Desktop on third-party (3P). The manual's site is open on the company firewall and loads in her own browser, but the fetch fails. Her company uses Microsoft Foundry for inference and blocks `api.anthropic.com`.

The blocked host matters here because of Claude Code's Web Fetch domain check, which contacts `api.anthropic.com`. When Code sessions can use Web Fetch, the tool that retrieves web pages, and `skipWebFetchPreflight` is not `true`, the perimeter firewall must allow `api.anthropic.com` for that check.

Her administrator adds the hostname for HTTPS on port 443. The requirement doesn't apply when `skipWebFetchPreflight` is set to `true` or when Code sessions can't use Web Fetch, although other features, such as the update feed, can still need the host.